**Confirming before Managed Agents resources are created or updated**

Between editing an agent file and changing the live agent on the Claude API sits a confirmation step. The plan appears on screen, and the person at the keyboard answers (y)es, (n)o or (d)etails. This is how the Anthropic CLI's `ant apply` behaves (2.18.0 or newer) when it is given paths, as below. Answering requires a terminal. A coding agent's shell has none, so there the plan is only printed, and applying takes `--yes`, a flag that stands for the user's approval of the plan.

```sh
ant apply agents/summarizer.md environments/cloud.yaml   # plan first, then the prompt
```